Anthropic's first-party Claude API, served at `https://api.anthropic.com`, gives developers direct access to the latest Claude models and features. Anthropic handles both billing and support for it. The API is the recommended route in three situations: building a new integration, needing full feature access, and wanting a direct relationship with Anthropic. It is one of two ways to reach Claude, the other being the cloud platform APIs on AWS, Google Cloud, and Microsoft Azure.